A finance manager at a logistics firm wants to know how much her company's AI assistant costs each week, and she is tired of waiting for the bill at the end of the month. Her company runs a Claude Enterprise organization on a consumption plan.

Anthropic addressed this need on May 7, 2026, when it announced that the Claude Enterprise Analytics API now reports cost. Admins of Claude Enterprise organizations on consumption plans can pull token usage and cost in US dollars through four new endpoints. An endpoint is an address that a program calls to request data.

The manager can ask an admin of the organization to pull these figures for her through the API. She should keep in mind that the endpoints were released in public beta.